Nested virtualization decides whether Claude Desktop on third-party (3P) can start its virtual machine for tasks on Windows virtual desktop infrastructure. Windows itself runs in a virtual machine there, so Claude's virtual machine starts only where the hosting platform exposes nested virtualization to it. Run the readiness check, a standalone program that confirms a device can run Claude's virtual machine, on one desktop in each pool. On desktops that reset when users sign out, also keep each user's Windows profile.